Two refusal events from a single Claude Code turn don't necessarily mean the user was refused twice. The API's server-side model fallback can retry a refused request on a different model, and the user doesn't see that first refusal. When the fallback model refuses as well, a second, final event can follow. The `claude_code.api_refusal` OpenTelemetry event separates the cases with `server_fallback_hop`: `true` marks a refusal that was already retried, and `false` marks a request that ended in refusal.